`cma-server` replaced `cma-onprem` as a name in self-hosted Claude Managed Agents, and releases after 0.15.0 use the new one. The change reaches anything of yours that names a command or an SDK helper package. When you upgrade from 0.15.0 or earlier, update three kinds of material: scripts, imports, and alerts that still contain the old name.